A fork of Anthropic's long-horizon coding agent demo will fail to deploy its preview if its CDK stack is named anything other than `canopy-app-stack`, the stack of the Canopy demo project. That name was written literally into the `--stack-name` flag of the CDK deploy step, and the same workflow also fixed its top-level `env.AWS_REGION` at `us-east-1`. LEARNINGS.md in the riv2025-long-horizon-coding-agent-demo repository, now archived after the AWS re:Invent 2025 demo, rated both values must-fix. The workflow file concerned is `deploy-preview.yml`.